Which tool should a marketer connect to Claude for which kind of material? Email results and campaign data come through the HubSpot connector, while sign-ups and product numbers come through Amplitude, and these two are the ones to add first. Past launch decks, published posts and the team's metric definitions come through Google Drive, which is connected next. Teams that store designs and templates in Canva can add the Canva connector too. Each connector gives Claude access to that tool.